**Q: Claude Cowork, Claude Code or Claude.ai: which one for which job?**

Anthropic's Claude Cowork Product Guide divides the work three ways under its advice to know when to hand work off. Claude Cowork is best for file-and-context work across tools, such as building a brief from meeting notes, a feedback hub and Slack threads. Production code across a repo should be handed off to Claude Code. For quick factual questions or conversational thinking, Claude.ai is the lighter-weight option. The guide counts knowing when to stop and hand off among the habits of the people who get the most out of Claude Cowork.